**Coloring text green or yellow in Claude Code's status line**

To make part of Claude Code's status line green or yellow, a script prints a color sequence before the text and a reset sequence after it. Green is `\033[32m`, yellow is `\033[33m`, and `\033[0m` returns to the default color. In Bash, output these with `echo -e`. Node.js scripts can write the escape prefix as `\x1b`, as shown below. These sequences are ANSI escape codes.

```javascript
const GREEN = '\x1b[32m', YELLOW = '\x1b[33m', RESET = '\x1b[0m';
console.log(`${GREEN}+2${RESET}${YELLOW}~1${RESET}`);
```